**A client's designer is joining one of our Slack channels as a guest. Which Claude Tag knob covers that, and where does its value come from?**

The knob is `guest_policy`, which sets what Claude does while a Slack guest is in the channel. An organization owner sees it in claude.ai as **How should Claude work in channels with guests**. In the Claude Tag API (beta, Claude Enterprise organizations only) its value is a guest policy object, not a string or a boolean.

The nearest level that sets it wins: the channel first, then its workspace, then your organization's Slack defaults. If none of them sets a policy, this one applies:

```json
{"type": "restrict"}
```